At a small design agency, nobody reviews security logs, and nobody has plans to start. Jo, who manages the agency's software, asks whether she has to start collecting Claude conversation records that no one would open.

She has a legitimate option. A Claude Enterprise organization with no review process, and none planned, can leave the Compliance API off for now. The Compliance API is the record that carries conversation content along with audit log events, and a record no one reviews isn't actually a control. The choice comes with a task: write down the condition that will turn it on.

It also comes with a cost that Jo should note alongside that condition. Until the Compliance API is on, questions about that period have no content record to draw on. When the condition is met, the Primary Owner is the one who enables it.